Which label belongs in a report on why a Claude Opus 5.5 conversation lost its replayed thinking, the offline one or the one the Claude API returned? The API's own response header wins whenever they differ. Preserved thinking is the API's check that earlier `thinking` blocks match the conversation that produced them, and an offline diff can only estimate how the API will classify an edit. That estimate is the `pattern` value reported by the Python script `prefix_diff.py`, which borrows the API's vocabulary without its authority.